**Capturing messages Claude sends through a tool in Claude Code**

When Claude writes to the user through a successful call to `SendUserMessage` or Cowork's `mcp__cowork__send_user_message`, Claude Code v2.1.332 or later can export the message text over OpenTelemetry, logging it ahead of any `PostToolUse` hooks. No such event arrives while response text is redacted. Include it with `OTEL_LOG_ASSISTANT_RESPONSES=1`, or with `OTEL_LOG_USER_PROMPTS=1` when the former is unset. The text is in the `response` attribute of a `claude_code.assistant_response` event whose `tool_use_id` matches the tool result event for the same call.